**Showing the branch's pull request in the status line**

The pull request that Claude Code's footer PR badge shows is also available to a status line script through its stdin JSON, as `pr.number` and `pr.url`. Nothing is supplied outside a git repository, before a pull request has been found, or after it has merged or closed. A review status of `draft`, `pending`, `changes_requested` or `approved` comes from `pr.review_state`; check for it separately, because `pr` can exist without it.